**Tuning an alert for denied role assumptions**

Question: I want to mute the noise from Anthropic's refused requests on our S3 bucket's IAM roles. Safe to ignore all of them?

Answer: Ignore only one kind. With Amazon S3 customer-owned storage for Enterprise Frontier Safeguards (beta), **Test setup** and Anthropic's daily bucket check send requests with the external ID or the source identity missing or wrong. The source identity is the value that names the kind of work Anthropic is doing. Your roles must refuse those requests, so such refusals are expected. Keep alerting on the other case: a role refuses a request that has your external ID and a source identity the role accepts. That refusal isn't expected, and it might mean that an AWS organization policy blocks Anthropic.